**The `ant` CLI is MIT-licensed, isn't it? That's what I have in my notes.**

Your notes describe the earlier license. `ant`, the Claude Platform CLI in the `anthropics/anthropic-cli` repository, is licensed under the Apache License, Version 2.0, having changed from the MIT License.

MIT still covers two things: versions released before the change, and third-party contributions merged before the change. If you recorded the license for a version released before the switch, your note remains correct for that version. The repository carries both texts, with the Apache terms in `LICENSE` and the MIT terms in `LICENSE-MIT`.